**With company sign-in, does Claude Code send our gateway an access token?**

*Our LLM gateway expects access tokens, and I took it for granted that's what arrives.*

By default it gets an ID token. When developers sign in with company accounts (Claude Code v2.1.347 or later), Claude Code places an ID token in the `Authorization: Bearer` header of its requests to the gateway. You can switch to an access token through `inferenceIdpOidc`, the setting that points Claude Code at your identity provider: add `bearerTokenType` and `scopes` to it. The gateway's validation has to change at the same time. It should check that each access token carries the gateway's own audience, the `aud` value assigned to it.